**Q: I call a JSON parser on every chunk of Claude's web search query as it streams in, and it throws errors constantly. One chunk was even an empty string. Is the API sending broken JSON?**

The chunks are fragments by design. In a streamed Messages API response, the input of a web search call (a `server_tool_use` block) arrives in `content_block_delta` events of type `input_json_delta`. Each carries a `partial_json` string, and the first one can be empty. Concatenate them in order and parse the result after the block's `content_block_stop` event.

These are the fragments from one `claude-opus-5-6` stream, joined in Python:

```python
import json

parts = ["", "{\"query", "\":", " \"weather", " NY", "C to", "day\"}"]
print(json.loads("".join(parts)))  # {'query': 'weather NYC today'}
```

Fragments can split mid-word, as `" NY"` and `"C to"` do here.